`compound_search` is the tool in Claude's ChEMBL connector that finds molecules in EMBL-EBI's ChEMBL database. It accepts three kinds of input: a molecule's name, its ChEMBL ID, or its chemical structure written as a SMILES string. The data it returns for a molecule includes molecular properties, synonyms, approval status, and ATC classifications. It is one of the connector's six primary tool calls.